**Transcript theme extractor (Claude Cowork)**

The transcript theme extractor is a sales use case on Claude Academy, built for Claude Cowork and estimated at 10 minutes. Cowork is pointed at a folder of customer call transcripts, reads them, and groups what customers say into themes. Each theme comes with a count and a quote. The result is a one-page themes brief written for product and marketing teams.